**Q: While Claude is in my Gmail fetching a contract for review with the Small Business plugin, could it also skim my other mail or draft a response to the vendor?**

Its instructions rule out both. The gmail-fetch.md reference file for the contract-review skill in Anthropic's Small Business plugin lists two things Claude must not do. The first is "Do not read emails unrelated to the contract (no general inbox trawl)." The second is "Do not send any reply or draft email during the review workflow." Drafting is covered along with sending, so Claude is told not to prepare even an unsent response to the vendor while the review is under way. The file has Claude use Gmail to find the contract email and read its attachment.